Turning the first page of a PDF by 90 degrees takes one shell command. The option `--rotate=+90:1` carries both the angle, 90 degrees, and the page number, 1, and the rotated document is saved as output.pdf. The tool that accepts this option is qpdf, one of the command-line programs that Anthropic's pdf skill in anthropics/skills describes for Claude.

```bash
qpdf input.pdf output.pdf --rotate=+90:1
```